**Q: SSH test passed in Claude Desktop. Now what?**

Save the connection with the **Add SSH connection** button. In the **Select remote folder** dialog, open the folder on the remote machine that holds your code and select **Select folder**. If that dialog doesn't appear, select **Choose folder** beside the environment selector (the **Code** tab control whose tooltip reads **Runs on** or **Environment**). If a menu opens, select **Folders** if you see it, then the **Open a folder on** item for your connection.

Claude Desktop may ask `Trust this workspace?`. Select **Trust workspace** only if you trust the folder's contents. Then type your task in the prompt box and press **Enter** to start the session, which runs Claude Code on the remote machine.